Ebbinghaus decay, auto-promotion and archiving together make up the entity lifecycle in a plugin that gives Claude durable memory across sessions. Stored entities in this plugin are subject to all three. Its Claude marketplace listing files the lifecycle under the phrase "Agent-first design," one of the features it claims for Perseus Vault.